Two separate questions arise when Claude works with tools: where the schemas and functions come from, and how Claude actually calls them. The calling side is named tool use. The supply side, when the schemas and functions come pre-built, is handled by MCP Servers under the Model Context Protocol (MCP). Treating the two as identical is a frequent mistake; they are distinct ideas that complement each other.